Raw HTTP calls to read or replace an IP allowlist need two headers that are easy to forget: `anthropic-version` and the beta header for this Claude Admin API feature. With the Python SDK the beta header is added for the caller, as it is with the `ant` CLI, so this call names no beta value:

```python
import anthropic

client = anthropic.Anthropic()
allowlist = client.beta.organization.ip_allowlist.retrieve()
```

A hand-built request has to include `anthropic-beta: admin-ip-allowlist-2026-10-22` itself.